What evidence shows that a certificate swap took effect? An on-call developer at a sports equipment league wants something concrete to paste into the change ticket for Claude's connection to the fixtures database.

After renewing your own server certificate on an MCP tunnel in Claude Enterprise, the evidence is in the proxy's log. On each install, the `mcp-proxy` log shows `TLS certificate reloaded` within 2 minutes of writing the new `tls.crt` and `tls.key`. A league with several installs reads the log on every one of them.

Helm has one exception. If the pods are in `Init`, the developer deletes them so that they restart, and skips the log check. Otherwise a missing line calls for a closer look, starting with whether the log contains `reload cert failed`.